`fto-triage`, the freedom-to-operate (FTO) triage skill in the ip-legal plugin of Anthropic's claude-for-legal repository, sorts its next steps by what the triage found. If every element of an independent claim maps to the product on a literal read, its recommendation is "Stop and get patent counsel." The typical options it lists are a formal FTO opinion, a design-around, a license, a validity challenge through inter partes review or post-grant review (IPR/PGR), or, rarely, proceeding at risk. The skill describes the choice as "a business decision informed by counsel."